An on-call engineer named Ravi finds a job that has been resending the same failed call all night. His team's rule is simple: any HTTP 503 gets retried. For one error on the Claude Messages API (`POST /v1/messages`), that rule is wrong.

Two authorization errors share status 503 and need opposite handling, so the handler must read `error.details.error_code` in the response body.

`authorization_check_inconclusive` means a required authorization check could not be completed for the request, and retrying will not help. The step to take is contacting Anthropic support.

`authorization_check_unavailable` means one of the organization's approvals from Anthropic could not be read right now, so nothing was done. This one should be retried, after the `Retry-After` delay if the response gives one.

Ravi's job was hitting the first code, so he stops it and writes to support.